Cloud sessions in Claude Code handle permission rules differently at a move to a new worker since version 2.1.319. If the session's deny and ask rules can't all be kept during that move, the session-scoped allow rules are dropped. As a result, the user may be asked for permission again.